An agent orchestrator built on the Model Context Protocol (MCP) may need to share application state in one case and keep it separate in another. In the sessionless design it can do either as needed, the model makes the decision about what is shared and what is isolated, and list endpoints can be cached across the points where sessions used to begin and end. These outcomes come from replacing sessions with identifiers that the server mints and the model carries, the explicit state handles of SEP-2567 (created 2026-03-11).